**"Build a scheduled repository reviewer" (Claude Cookbook, August 2026)**

"Build a scheduled repository reviewer" is a Claude Cookbook recipe by Cody Anthony that uses the Claude Agent SDK. The agent it builds reviews a repository on a schedule and is read-only. It resumes its session from one run to the next, and it returns verdicts that are validated against a schema and that link each review to the previous one.